**You deployed an MCP tunnel with your own server certificate: which CA procedure applies?**

What you supplied at deployment decides how a Claude Enterprise MCP tunnel's certificate authority (CA) gets replaced. If that was a server certificate, shown in Helm values as `serverCertSecret`, follow the procedure called "Replace the CA of your server certificate". Installs that supplied no certificate, or a CA with its key, have their own procedures. Don't begin the steps until you have finished preparing for the replacement, which covers tooling, an Owner's help, and space for another CA on the tunnel.